Going through a log generates plenty of output that a Claude Code user has no need to keep, and such work is best done in a different context. That other context window gets the tools, `CLAUDE.md` and a system prompt of its own, though none of the main conversation. Only the answer it chooses to report returns; everything else is discarded. The price is its own turns, plus occasional re-reading of material the main session already held, so small jobs gain nothing. A user can request this directly with "go through this log in a subagent".